**Q: Our setup scripts still set `DISABLE_GROWTHBOOK` for Claude Code. Is that dead now? Some machines are on older versions.**

It still works. `DISABLE_GROWTHBOOK` is the older name of `CLAUDE_CODE_DISABLE_FEATURE_FLAGS`, the Claude Code environment variable that turns off feature-flag fetching. The newer name requires v2.1.319 or later.

For your older machines, the old name matters: `DISABLE_GROWTHBOOK` is the only one that Claude Code v2.1.124 through v2.1.318 read. Switching the scripts to the new name alone would have no effect on installations in that range, so keep the old name while those versions are in use. With feature-flag fetching off, Remote Control and the other features that need it are unavailable.